**Batches, Skills, and Files in the Claude Console on Claude Platform on AWS**

**Batches** lists batch processing jobs, **Skills** covers Agent Skills, and **Files** holds uploaded files. On Claude Platform on AWS, each of these Claude Console pages supports both viewing and managing its resource. All three read and write through the AWS gateway, which means that the IAM actions for Claude Platform on AWS determine who has access to them.